A Claude Code plugin is able to run hooks and MCP servers, so check what it contains before you install it. The details pane in the terminal gives the description and may also enumerate the plugin's commands, agents, skills, hooks, MCP servers, and LSP servers under the label **Will install**. Plugins from local or custom marketplaces may not have that list; the pane can say `Components will be discovered at installation` in its place.